**Checking a log filter after moving to API version `2026-10-21`**

A filter written to match the Claude API key by header name depends on the header that the SDK uses, and so do middleware and test stubs that inspect outgoing requests. Upgrading an Anthropic SDK to the release for API version `2026-10-21` moves the key into `Authorization`, in the form `Bearer <key>` (Foundry clients excepted). The migration therefore includes finding and updating every place in your own code that reads `X-Api-Key`.